Two dated tool versions gained support in Anthropic's Ruby SDK during June 2026. The 20260318 web fetch tool arrived on 2026-06-29 in version 1.51.0. A code execution tool arrived on 2026-06-18 in version 1.49.0, a release that also gave the client HTTP middleware, and that tool's identifier is `code_execution_20260120`.